Error handling that watches only HTTP status codes misses failed web searches on the Claude Messages API, because a tool error such as an exceeded rate limit still arrives in a 200 response. The sign is the shape of `content` in the `web_search_tool_result` block. A list means the search ran, while a lone object means it did not succeed. That object carries an `error_code` and has the type `web_search_tool_result_error`.

```json
"content": {
  "type": "web_search_tool_result_error",
  "error_code": "too_many_requests"
}
```